After working through cash, late invoices and timesheets, a moving company's owner wants a single summary of where things stand before payday. Step 4 of the plan-payroll skill, in Anthropic's Small Business plugin, supplies one recap in a fixed order.

The cash verdict comes first. Next is what was sent and to whom, then the projected position if the reminders convert. Last is the staged run: headcount, total hours, total gross, cash leaving the account, pay date and any flags left open.

The skill illustrates this with an owner named Ray Okonkwo, who sees it in four lines: "cash short USD 4,200 on the 15th, three reminders sent covering USD 6,800, two likely inside the window, run staged for 9 people at USD 18,340 with one missing punch still open on Marcus."